Mateo writes a small reminder bot that nudges colleagues who were handed a Claude Enterprise setup task. It works for most people but finds no user for the new network technician, who was assigned domain verification before joining the organization.

The bot reads the `admin_setup_checklist_step_delegated` activity from the Compliance API (`GET /v1/compliance/activities`), which records that a step of the admin setup checklist was delegated. Two optional fields identify the delegate, depending on membership:

- `delegate_user_id` is the tagged ID of the organization member. It is absent when the step went to an email address that has not joined the organization.
- `delegate_email` is the address the step was delegated to. It is present only when the delegate is not yet a member.

Mateo updates the bot to use `delegate_user_id` when it exists and `delegate_email` otherwise. The technician's `verify_domain` record carries the email address.